**How to save a login for Claude's cloud browser**

Saved logins, a beta feature Anthropic announced for Claude on Dec 18, 2026, let Claude's cloud browser sign in to a website for you after you have saved your login for it once. These steps describe the setup under the default settings.

1. **Use a supported surface.** The feature works in the cloud browser (beta). You can use it on web, Mac, or iOS, and in either Claude or Claude Duet.
2. **Start a browser task that reaches a sign-in.** Saving happens during a browser task, at the moment you sign in to a site.
3. **Select "Save for next time."** This option, chosen while you sign in, is how a login gets saved for later visits.
4. **Approve later sign-ins.** Unless you change the login's setting, the saved password is locked with your passkey. On each later visit, the sign-in waits for your approval.

**When saving isn't possible.** Not every site's login can be stored. Anthropic says some logins can't be saved, and names many banks and single sign-on providers among them. If the site in your task falls into that group, Claude will have no saved login to use there.